**Q: Already at a 90,000 compaction trigger on Claude Haiku 5.5. Worth going to the minimum?**

The measured gain was small. The lowest trigger allowed for compaction at a token threshold is 50,000 tokens. In Anthropic's October 21, 2026 test on Claude Haiku 5.5 with the Messages API, that setting cost $0.00166 USD per request, against $0.00181 USD at 90,000 tokens.

The large drop comes earlier: the default 150,000-token trigger cost $0.00605 USD per request, so moving to 90,000 captured nearly all of the saving. All three per-request figures cover the span from the request after the first compaction through the last compaction, not the whole session. The test conversations were filler text, with 10,000 tokens added on each user turn.